**"Local network access" and `builtinBrowserBlockedDomains` in third-party deployments**

For third-party (3P) deployments, Claude Desktop v4.4212.0 (2026-10-29) added the per-site "Local network access" setting to the built-in browser, the browser associated with the `builtinBrowserEnabled` setting. The user is asked whether to allow access when an https site first tries to reach an app on the computer or a device on the network. Administrators should note one limit: `builtinBrowserBlockedDomains` can block devices, but it cannot block local apps.